# Briefing: the Landbot plugin in the Claude Marketplace

Landbot is the name of a plugin listed in the Claude Marketplace, at https://claude.com/marketplace/plugins/landbot. The same name belongs to the plugin's maker, since the listing credits it as "Made by Landbot", and to the product in which the resulting agents are built. The listing is marked "Anthropic verified".

**What the plugin is for.** The Landbot plugin lets a user build AI agents and chatbots in Landbot and then publish them. The user does this work from a coding agent, meaning an AI assistant that carries out software tasks on the user's instructions. Two kinds of agent are therefore involved: the coding agent is where the user works, and the AI agents and chatbots in Landbot are what the work produces.

**What the published agents do.** The listing names three jobs for them:

- They qualify leads, that is, they work out which prospective customers are worth pursuing.
- They book meetings.
- They answer customer questions.

**Where they run.** According to the listing, the agents and chatbots do these jobs in two places, on the user's own website and on WhatsApp.